**Supporting files of `contact-center/android`**

The `contact-center/android` skill, which covers the Zoom Contact Center SDK for Android in the partner-built Zoom plugin (anthropics/knowledge-work-plugins), links to five supporting files. Four are quick links, on SDK lifecycle, service patterns, an Android reference map and common issues. The fifth, RUNBOOK.md, is a 5-minute preflight and debugging checklist.

```
concepts/sdk-lifecycle.md
examples/service-patterns.md
references/android-reference-map.md
troubleshooting/common-issues.md
RUNBOOK.md
```